**Is there a Claude plugin that takes an HTML page and puts it on the web?**

Yes. Build Once AI Pages, a plugin listed in the Claude marketplace, publishes and hosts web pages from an AI. Its listing describes the process as a single step: an HTML page or a small static site goes online at its own address, ready to share. Two kinds of content are named there, a lone HTML page and a small static site, so those are the things the listing says it will publish. The plugin covers both publishing and hosting, which means the page is put online and also served from the address it receives. The marketplace listing for Build Once AI Pages carries an "Add to Claude" link.